**Reading a Claude Tag Bundle through the beta Organization API**

A Bundle is a Claude Tag object with a name, a description and instructions. It can be attached to a Slack channel or a Slack workspace, and it can hold Plugins, GitHub repository access, credentials and domains. Get Bundle returns one Bundle and leaves out everything that the Bundle grants, so a full picture takes five requests:

```
GET /v1/organizations/claude_tag/bundles/{bundle_id}
GET /v1/organizations/claude_tag/bundles/{bundle_id}/plugins
GET /v1/organizations/claude_tag/bundles/{bundle_id}/repositories
GET /v1/organizations/claude_tag/bundles/{bundle_id}/credentials
GET /v1/organizations/claude_tag/bundles/{bundle_id}/domains
```

The second request, Get Bundle Plugins, answers with the identifiers of the Plugins that the Bundle holds.

The third, Get Bundle Repositories, reports the GitHub repositories to which the Bundle gives Claude either write access or read-only access, under their current names. Two kinds of access are missing from its response: access to the repositories of a personal account, and access that Claude's GitHub App cannot use now.

List Bundle Credentials, the fourth request, orders the Bundle's credentials by `created_at` with the newest first. A single credential is fetched with Get Bundle Credential, which appends `/{credential_id}` to the same path. Neither response contains a secret.

The last request, List Bundle Domains, shows the hosts that the Bundle allows or blocks, again newest first by `created_at`. Each such rule is a Bundle Domain, and it governs requests in the sessions that can use the Bundle. In an Anthropic-hosted environment, the rule does not apply to Claude's fetch tool, nor to API requests and Git operations on GitHub.